Two weeks were set aside to upgrade a local-news tool that summarizes city council meetings from Claude Opus 4.7 to Claude Opus 4.8. The developer expects to rewrite the request code.

No rewrite is needed, because both models share one API surface: adaptive thinking only, with sampling parameters and `budget_tokens` (a manual thinking allowance) removed. A request that works on Claude Opus 4.7 already respects those rules, and Claude Opus 4.8 adds no new breaking changes. The upgrade is a swap of the model ID to `claude-opus-4-8` plus prompt re-tuning, so the time is better spent comparing summaries and adjusting instructions.

The Models API in the Python SDK confirms thinking support:

```python
m = client.models.retrieve("claude-opus-4-8")
if caps := m.capabilities:
    caps.thinking.types.adaptive.supported
```

Code that still sends sampling parameters or `budget_tokens` has to drop them for either model.